**Got a sample of the final prompt in a RAG setup with Claude?**

Claude Academy's "Building with the Claude API" course gives this example for retrieval-augmented generation (RAG):

```
Answer the user's question about the financial document.

<user_question>
How many bugs did engineers fix this year?
</user_question>

<report>
## Section 2: Software Engineering
This division dedicated significant effort to studying various infection vectors in our distributed systems
</report>
```

An instruction comes first. The user's question follows inside `<user_question>` tags, and the retrieved chunk, meaning the piece of the document found to be most relevant, goes inside `<report>` tags. You send the combined text to Claude for a response.